Chloe leads customer support for a research assistant built on the Claude API. A user's profile shows a limit from Anthropic, and she needs to know whether to tell him there is something he can do about it.

The answer is in the user profile's `enforcement_actions` array (beta; absent under `user-profiles-2026-09-04` and earlier beta headers). An entry with `type: "restriction"` means Anthropic has limited how it serves the end user until the action is resolved, and the user may still be served in part. Its `id`, of the form `enac_...`, stays stable while the action is open.

Chloe reads the `action` field. `verify` means the end user can clear the restriction now by passing an identity check. `null` means there is nothing the user can do now to clear it, which includes the time while Anthropic reviews an identity check he submitted.